**Q: The balance sheet only shows net PP&E and a total for long-term debt. Where am I supposed to find the detail to build my supporting schedules?**

Look in the Notes to Financial Statements. The SEC filings reference in Anthropic's 3-statement-model skill (model-builder plugin, anthropics/financial-services) points to four notes. The Property, Plant & Equipment note provides gross PP&E, accumulated depreciation and useful lives. The Debt note provides the maturity schedule, interest rates and covenants. The Revenue note holds segment breakdowns and geographic splits, and the Leases note separates operating from finance lease obligations. Pulling this detail is step five of the reference's six-step extraction process.